**Workspaces get archived in the Rust SDK, so I figure RBAC groups have an `archive` method too. Right?**

They do not. In the Anthropic Rust SDK, an RBAC (role-based access control) group is deleted: `client.organization().rbac_groups().delete(RbacGroupDeleteParams)` sends `DELETE /v1/organizations/rbac_groups/{rbac_group_id}` and returns `DeletedRbacGroup` when awaited.

Two more methods act on a single group at that same path. `retrieve(RbacGroupRetrieveParams)` sends `GET` to read the group, and `update(RbacGroupUpdateParams)` sends `POST` to change it. Both return `RbacGroup`.

```rust
// update_params: RbacGroupUpdateParams
// returns RbacGroup
client.organization().rbac_groups().update(update_params).await

// delete_params: RbacGroupDeleteParams
// returns DeletedRbacGroup
client.organization().rbac_groups().delete(delete_params).await
```

You are right about workspaces: `client.organization().workspaces()` has `archive(WorkspaceArchiveParams)`, but `rbac_groups()` has no such method.